A user who wants to look at a PDF on screen, and not only pull text out of it, can do so through the PDF Viewer plugin in Anthropic's anthropics/knowledge-work-plugins repository on GitHub. The plugin shows documents in a live, interactive viewer, and the command for bringing one up is `/pdf-viewer:open`. That command accepts an optional path or URL, written `[path-or-url]` in its argument hint, and its instructions live in `pdf-viewer/commands/open.md`.